**`--base-url` together with `--profile`**

`--base-url` overrides the API base URL for a command of `ant`, the Claude API's CLI. Alongside `--profile`, which selects a named profile, it is one of two ways to name a proxy or gateway; the other is the profile's own `base_url` setting.

```bash
ant models list --profile <name> --base-url <gateway-url>
```

`ANTHROPIC_BASE_URL` is no substitute here. Requests made with `--profile` ignore that variable, along with any `Authorization` or `X-Api-Key` line in the custom-header variable `ANTHROPIC_CUSTOM_HEADERS`, except when a key or token is piped to the command.